Suppose a batched Claude API request asks "What's the S&P 500 at today?" and its `tools` parameter defines a client tool named `get_stock_price`. The response might hold this block:

```json
{"type": "tool_use", "id": "toolu_01D7FLrfh4GYq7yT1ULFeyMV", "name": "get_stock_price", "input": {"ticker": "^GSPC"}}
```

Your code performs the lookup for `^GSPC` and reports the price in a later `user` message:

```json
{"type": "tool_result", "tool_use_id": "toolu_01D7FLrfh4GYq7yT1ULFeyMV", "content": "259.75 USD"}
```

The answer is tied to its call because both blocks share one identifier. In the beta Message Batches API, the `tool_use` block holds it in `id` and the `tool_result` block holds it in `tool_use_id`.